**Am I right that reading meeting context, sharing the app and inviting people from a Zoom App all depend on the same OAuth scope?**

Yes. Zoom Apps SDK capabilities, the APIs an app asks to use, need matching OAuth scopes enabled in Zoom Marketplace, according to the zoom-apps-sdk skill in the partner-built Zoom plugin from Anthropic's knowledge-work-plugins repository. The three you describe are `getMeetingContext`, `shareApp` and `sendAppInvitation`, and each requires `zoomapp:inmeeting`.

The skill maps eight capabilities to that one scope:

- `getMeetingContext`
- `getUserContext`
- `shareApp`
- `openUrl`
- `sendAppInvitation`
- `runRenderingContext`
- `authorize`
- `getMeetingParticipants`